Web fetch involves a party outside Claude Platform: the publisher of the website being read. The content that the tool retrieves is returned in the API response, and the tool is eligible for Zero Data Retention, with restrictions on Covered Models and, by default, no Legacy ZDR or EFS ZDR eligibility for `web_fetch_20260209` and later. Publishers, however, might retain request data according to their own policies. Fetched URLs and request metadata are examples of such data.